**`routes` and `upstream.allowed_ips`: two limits on a tunnel's reach**

`routes` and `upstream.allowed_ips` both live in `config/mcp-proxy.yaml` of a Claude Enterprise MCP tunnel on Docker Compose. Entries under `routes` should name only MCP servers that require OAuth, plus their authorization server if sign-in needs it. `upstream.allowed_ips` protects against server-side request forgery, and it should hold the narrowest IP ranges that cover the routed servers. The reference config shows this value, which you adjust to your own servers:

```yaml
upstream:
  allowed_ips:
    - 10.0.0.0/8
```